`TYPE_CHECKING` imports have a narrow use in anthropics/anthropic-sdk-python. The repository's CLAUDE.md allows an import under `TYPE_CHECKING`, or a quoted annotation, only for a real import cycle or an optional dependency. A neighboring rule prefers `typing_extensions` backports to code gated on the Python version, because a version gate is easy to miss when the minimum supported version moves.